The `source` argument of the `anthropic_beta_skills` data source, part of the public beta Anthropic Terraform provider, is an optional String that filters skills by where they come from. With `"custom"`, only user-created skills are returned. With `"anthropic"`, only Anthropic-created skills are returned. When a value is provided, skills from other origins are left out of `items`, the read-only list of results.

```hcl
data "anthropic_beta_skills" "user_created" {
  source = "custom"
}
```